Uploading a new version of a document from Claude corresponds to the tool `add_document_version`, and `get_document_version` is its counterpart for getting a version. A document itself is covered by `get_document` and `delete_document`. Three more tools, `create_folder`, `get_folder` and `delete_folder`, deal with folders. These seven belong to Papermark, the Claude marketplace plugin for managing data rooms and tracked documents.